Why shouldn't a first experiment with your own encryption key run in the Claude Enterprise organization that everyone uses? The organization takes exactly one key, the key applies organization-wide, and some features turn off or change for all users when it goes in. None of this can be reversed, because adding the key is permanent. For those reasons, a separate organization is the place to test customer-managed encryption keys (CMEK) on Claude Enterprise.